Type safety, imports and the `tsconfig.json` configuration are the TypeScript-specific items to review in a Claude Agent SDK application written in that language. A full review also covers the installed SDK and its version, SDK usage patterns, how the agent is initialized and configured, the handling of `.env` and API keys, error handling and functionality, and whether the documentation is complete. In the Agent SDK Development Plugin, the agent that performs these checks is `agent-sdk-verifier-ts`.